A misspelled key, a file at the wrong path, a Windows registry value placed under `HKEY_CURRENT_USER` or given a name other than `Settings`, or a Claude Code process that was already running can each keep the managed settings from reaching Claude Code on a Claude for Government device. The fix is to verify the settings location for that operating system (on Linux, `/etc/claude-code/managed-settings.json`), quit Claude Code, and launch it again. Users notice the problem as an offer of claude.ai and Claude Console sign-in where the **Cloud gateway** screen should be. Claude Code on Claude for Government is in early access.